# How to Write a Lean SKILL.md

These steps follow the advice of the skill-development skill, part of Anthropic's plugin-dev toolkit for Claude Code plugins.

1. **Create the required file.** A skill is a directory, and it must contain `SKILL.md`. That file needs YAML frontmatter (a metadata block at its top) with `name` and `description`, followed by Markdown instructions. The subdirectories `scripts/`, `references/` and `assets/` hold bundled resources and can be left out.

2. **Make the metadata specific.** The `name` and `description` determine when Claude will use the skill. State exactly what the skill does and when it applies.

3. **Phrase the description in the third person.** Write "This skill should be used when..." instead of "Use this skill when...".

4. **Limit the body to essentials.** Keep only essential procedural instructions and workflow guidance in `SKILL.md`. Move detailed reference material, schemas and examples into files under `references/`, the directory for documentation that Claude loads as needed. Detailed information should go there by preference unless it is truly core to the skill. The aim is to keep information discoverable without hogging the context window.

5. **Store each piece of information once.** It should live in `SKILL.md` or in a references file, not in both. A financial schema placed in `references/finance.md`, for instance, should not be repeated in the body.

6. **Add search patterns for big files.** If reference files are large, meaning more than 10k words, include grep search patterns for them in `SKILL.md`.